The style and character of a support bot should be the same in the fortieth message of a complicated case as in the greeting. For chatbots built on Claude, Anthropic recommends taking steps that prevent shifts in style and breaks in character, however long or complex the interaction becomes. Among the input and output guardrails for customer service deployments, this one goes by the name "increase output consistency."